**Test plan: when can a schema request end in a refusal despite fallback?**

*We use structured outputs and strict tool use with Claude API server-side fallback (beta). Which schema-related cases should I cover?*

Cover four. They apply when the requested model or a fallback model is later than Claude 5.5, and each can return a refusal with no further fallback attempt.

With or without streaming:
1. The refusal arrives after output that didn't match your schema.
2. The requested model accepts the schema, but the API can't enforce it on the fallback model. Such a request isn't rejected up front.

On streams only:

3. The refusal cuts off a strict tool call.
4. Text has already been delivered, and the request has a JSON output format.